A pastry chef asked Claude for a webpage showing her cakes and got something tidy and readable but plain. The fonts look ordinary, the colors feel like presets, and the spacing is merely fine. She wonders whether this is the only look Claude can produce.

It is a known tendency: Claude can sometimes opt for more functional design choices, such as standard fonts, default colors and adequate spacing. More varied output comes from trying different prompting techniques. She can reference a quality benchmark, frame Claude as a domain expert such as a senior designer, ask Claude to grade and refine its own output, or tell Claude what not to do. With one of these in her next prompt, she asks Claude to rework the page.